Entries in the Model Context Protocol (MCP) SEP review queue come in two review types, and SEP-3398 (accepted 2026-10-14) sets a different linking rule for each. A formal review entry links to the canonical upstream SEP pull request, the PR in the main MCP repository. A pre-review entry has a lighter requirement: it may point to an initial proposal that has neither an upstream SEP number nor completed approval from its sponsoring group.